Live artifacts, scheduled tasks, and project files from both Claude Desktop on third-party (3P) and standard Claude Desktop land in `~/Claude/` by default, although each mode shows only what it wrote while the migration to Claude Enterprise is off. Giving 3P mode a separate location is a step for the user. The result is a full copy: the other mode's files come along to the new location, and the original folder isn't removed. The control is the **Change** button beside **Storage folder** in **Settings > Desktop app**.